**Removing a member's personal GitHub account from a Claude organization**

An Owner who wants a member's personal GitHub account disconnected from a Claude Team or Enterprise organization has two routes. One is to ask the person who owns the account to uninstall the Claude GitHub App from it. The other depends on the organization limiting which accounts can be linked, which is done with the **Only allowed accounts can be linked** setting. With that limit in place, the Git providers page lists linked personal accounts and the Owner unlinks them without the member's help.